Ticket sales at a theater chain are reconciled by an agent whose tools will run on three of the company's servers. While writing the setup request, the developer searches for somewhere to declare those three machines and the subnet that they share.

Such fields do not exist in Claude Managed Agents. The whole configuration of a self-hosted environment, one where tools execute on your own infrastructure, is `{"type": "self_hosted"}`. It has no pool, capacity or networking sub-fields, since those are controlled on the developer's side. In the Python SDK the request looks like this:

```python
import anthropic

client = anthropic.Anthropic()

environment = client.beta.environments.create(
    name="self-hosted", config={"type": "self_hosted"}
)
```

Machine count and network rules belong in the theater's own deployment tooling. What links a server to the environment is a worker running on it, started with `EnvironmentWorker.run()` or `ant beta:worker poll`.